**Memo to a new teammate: programmatic tool calling in our Claude integration**

You will soon see Claude Messages API responses with `stop_reason: "tool_use"` that hold a client `tool_use` block and a server-side block with no result. In ordinary tool use, that shape means the API postponed a server tool until our own tools have run. Programmatic tool calling gives it another meaning. There, code running inside the `code_execution` tool requests our tool, and the `caller` field on the `tool_use` block names the `code_execution` block that made the request. The code is already under way and has paused for our answer, so our `tool_result` blocks let it resume. They do not start a deferred tool.

The user message we send is identical in both situations: `tool_result` blocks and nothing else. Adding text after them is rejected with a 400 `invalid_request_error`. Under programmatic tool calling the message includes `only tool_result blocks are allowed`. With a waiting web search it includes ``was found without a corresponding `web_search_tool_result` block``, since the extra content ends Claude's turn too early.

The request around that message needs care. For programmatic calls, pass back the `id` found in the response's `container` field. The same habit applies to any mixed response that includes a `container`. Resend the `tools` array as it was, because removing a waiting web search tool returns a 400 containing ``but no `web_search` tool was provided``. A waiting `mcp_tool_use` block also needs the same `mcp_servers`.

Do not treat a missing `code_execution` result as a bug after your first reply. That block arrives once the code completes, and the code may need more than one round of tool results. If a request enables Resumable Messages (beta), use that feature's steps instead.